**Q: Cleanup question. In Claude Managed Agents, which threads do I archive myself, and which go away without me?**

It depends on how the work was handed off in multiagent orchestration (beta).

A subagent is an agent that the session's agent delegates to directly. Its thread stays available until you archive it, and during that time the agent can send it follow-up messages, for example to ask for a revision after a report.

A workflow run is the background execution of a program that the agent wrote to run many agents. The server archives each of the run's threads by the end of that run, so that step is not yours. The agent cannot send follow-up messages to those threads, although you can read each of them.